Owen enabled server-provided procedures for his Amazon Bedrock users last week. Half the team sees them. The other half routes traffic through a company proxy that tracks usage, and for them nothing appears.

The procedures are MCP skills in Claude Code, which come from Model Context Protocol servers. On a cloud provider, they require Claude Code to connect to the provider's own endpoint. They stay off when `ANTHROPIC_BEDROCK_BASE_URL` or a similar variable points at a proxy or LLM gateway, and also when Claude Code connects through a Claude apps gateway. Setting `disableDirectMcpSkills` to `false` in managed settings doesn't change that.

Owen finds `ANTHROPIC_BEDROCK_BASE_URL` aimed at the proxy on the affected machines. To give those developers MCP skills, he has to connect their Claude Code to the Bedrock endpoint itself.